**Q: What do I actually get from combining caching, screenshot pruning and compaction in a Claude computer use agent?**

Anthropic names three results in its May 13, 2026 article "Best practices for computer and browser use with Claude". The layers are cache breakpoints, a cache-aware rolling buffer that replaces old screenshots with placeholders in batches, and server-side compaction (beta summarization of the conversation) paired with client-side truncation. With all three in place, Anthropic says a typical long-horizon session will hit the prompt cache on the vast majority of turns and keep total input tokens bounded well below the context window. It will also preserve enough history through compaction events that the agent doesn't lose track of the task. The article's guidance covers the Claude 4.6 family and Claude Opus 4.7.